**`/batch` outside a git repo: possible?**

Yes, under one condition. Claude Code 2.1.281, released September 23, 2026, improved the `/batch` command so that it was no longer limited to running inside a git repository. It could also run where a WorktreeCreate hook provides the agent worktrees, meaning that the hook supplies the worktrees the agents use.

So `/batch` has two qualifying setups as of that version: a git repository, or a place where a WorktreeCreate hook provides the agent worktrees. If your project is not a git repository, the hook is the piece you need. Check your installed Claude Code version with `claude --version`, since the improvement arrived in 2.1.281.